For agency users to work in Cowork, Claude Desktop's agentic workspace, their Windows devices have to meet a prerequisite beyond the app installer and the Claude for Government configuration profile. An optional component of Windows is needed, and its name is **Virtual Machine Platform**. The Windows fleet checklist for Claude for Government explains what an administrator can do if some devices are not ready for Cowork.